**The 32MB request limit of the Claude API**

32MB is the request limit of the Claude API. Because Claude Code gets its model responses by calling that API, a request that is too big surfaces in Claude Code as an error, filed among the request errors. Users see either `Request too large for the API's 32MB request limit` or the shorter `Request too large`.